**Q: Auto mode, Claude Desktop on 3P, Linux. Can Claude kick off my scheduled task immediately without a prompt? Can a scheduled run pause itself?**

In Claude Desktop 20.12914.0 or later, both go to Auto mode's safety classifier instead of a prompt. This applies in the Claude tab on macOS and Linux. The classifier decides whether Claude can start one of your scheduled tasks right away, and whether a scheduled run can pause its own task.

Other changes from inside a scheduled run stay prompted: the run still asks before it creates, changes, or deletes a scheduled task. Your organization's `"ask"` and `"blocked"` policies, set per tool in a managed MCP server's `toolPolicy`, continue to apply.